**Putting together an on-call runbook for failed Plugins API uploads. What action goes next to each response?**

These actions cover Create a plugin and Create a version:

* **`400`, `401`, `403`, `413`:** Fix the cause.
* **`429`:** Wait the time in `retry-after`, then resend.
* **`404`:** Check the IDs you sent and the other causes of a `404`. If none fits, handle it as a `5xx`.
* **`409 plugin_name_taken`:** First check whether your own earlier attempt created the plugin.
* **No response, or a `5xx` other than `registration_pending`:** Find out whether the upload was stored.

A `503` with `registration_pending` needs its own entry, since the files were stored and the registration must run again. Each line assumes one request, and SDK retries can send several.